Starting a call or an SMS in a Zoom Phone integration is done via `zp-make-call` or `zp-input-sms`, per the partner-built Zoom plugin for Claude in the anthropics/knowledge-work-plugins repository. In the other direction, the app listens for events matching `zp-call-*` and for `zp-sms-log-event`, and events for AI, contacts and notes are optional additions to that stream. The plugin's phone skill groups both the sending and the receiving under stage four of its seven-stage lifecycle, which it calls Engage.